`interleaved-thinking-2025-05-14` is the beta that lets Claude think between tool calls when a request uses extended thinking, Claude Platform's deprecated fixed-budget thinking mode. Without this beta, extended thinking does not interleave. It interleaves on Claude Opus 4.5 and Claude Haiku 4.5, and also on Claude Sonnet 4.5, Claude Opus 4.1, Claude Opus 4, and Claude Sonnet 4.